**Surely a single sentence in a system prompt can't fix long silences from Claude Fable 5.2?**

It did a good part of the job in Anthropic's testing, where this sentence cut most long silent stretches on workflow automation tasks:

```text
Every few tool calls, give the user a one-line update on where things stand.
```

The sentence is the fallback for two situations: your harness (the code driving the agent loop) can't append a reminder after silent steps, or your platform has no mid-conversation system messages. Check also that your client shows the updates. Claude Fable 5.2 returns them as `thinking` blocks, which are empty at the default `display` of `"omitted"`, so use `"summarized"` or `"updates"` (beta, `thinking-display-updates-2026-08-18` header). Change the system prompt in new conversations only.